**Q: What do I have to put in a tool definition when I count tokens for a request with my own tools?**

On the Claude API's beta token counting endpoint, `POST /v1/messages/count_tokens`, every client tool (a tool that your own code runs) is an entry in the `tools` array with three parts. The `name` identifies the tool. The `description` is optional, but including one is strongly recommended. The `input_schema` is a JSON schema, draft 2020-12, describing the shape of the `input` that the model will produce in its `tool_use` output content blocks. This applies to client tools. Server tools, such as the web search tool, each have their own behavior and are documented individually.